Because the Message Batches API is asynchronous, holding data on the server is part of how it functions. Inputs, the Claude Messages requests in a batch, have to be kept while the system processes each one independently. Outputs, the generated responses, have to be kept until the developer comes back for them. Both are stored until the batch completes and the results are retrieved, and retention lasts up to 29 days after batch creation.